**Q: Why would anyone turn Claude's effort *up* in a project about cutting wait time? Isn't down the only useful direction?**

A latency sweep on the Claude API should cover both directions. Effort determines how many tokens the model spends, and lowering it shortens each call. In an agent loop, though, the level usually changes how many calls happen too, so per-call time does not settle which level finishes the task soonest. Testing levels above the default as well as below it lets the eval answer that. Include only the levels the model accepts with the `thinking` setting your code sends.

A higher level is a paid lever. Work out what it adds per task and count that amount against your cost limit before adopting it.